`"$ref": "#"` is a reference to the root schema. The Claude API accepts it in a structured outputs schema when it sits outside `$defs` and `definitions`, but acceptance doesn't make recursion usable: recursive schemas aren't supported. Return a tree as a flat array in which every item names its parent. Some rules differ on Claude 5.5 and earlier models.

```json
{
  "type": "array",
  "items": {
    "type": "object",
    "properties": {
      "employee": { "type": "string" },
      "manager": { "type": ["string", "null"] }
    },
    "required": ["employee", "manager"],
    "additionalProperties": false
  }
}
```